**Avoiding gaps and crackling in streamed speech**

Gaps or crackling between audio chunks are faults that a production voice assistant built on Claude and ElevenLabs has to prevent, and streaming alone leaves that work to the developer. The remedy is careful management of audio buffers together with pre-buffering strategies. The Claude Cookbook notebook "Low latency voice assistant with ElevenLabs" names this implementation challenge Continuous Audio Playback.